**Ruby newcomer here. How do I say no to a tool call while looping over Claude's tool runner, and is there a catch?**

Inside `each_message`, look at the tool call in the yielded message, build a `tool_result` for every call, and feed both turns to the runner (beta) yourself:

```ruby
runner.feed_messages({ role: "assistant", content: message.content }, { role: "user", content: tool_results })
```

This is a take-over, and in the Ruby SDK it does keep your tool function from running. The catch is the loop bound. `max_iterations` normally caps the whole loop, but it doesn't count turns that you take over with `feed_messages`. Keep a counter of your own, add one for each take-over, and stop when it reaches the limit you choose.